Editing the system prompt, the tools or an earlier message after Claude Sonnet 5.5 has produced a thinking block can make a later Claude API request fail with an invalid-`signature` 400. The error is not guaranteed: if `prefix_mismatch_behavior` isn't set, the request may or may not be rejected. This behavior is the history-editing check for preserved thinking. Its setting lives at the path below, needs the beta `thinking-binding-controls-2026-08-01`, and sits inside `block_binding`, which Claude Sonnet 5.5 takes only while thinking is on.

```text
thinking.block_binding.prefix_mismatch_behavior
```